# `service.name` and instrumentation scope on Anthropic OpenTelemetry spans

`service.name` and the instrumentation scope differ between the two emitters of Claude OpenTelemetry spans.

| Property | Spans from the Claude API | Spans from the Anthropic SDK |
| --- | --- | --- |
| `service.name` | `claude-platform` | The application's own `service.name` |
| Instrumentation scope | `com.anthropic.claude-platform` | `com.anthropic.sdk.<language>` or `com.anthropic.sdk.cli` |

On the SDK side, the scope gains a `.<platform>` suffix when the client is a cloud platform's client, and the scope carries the package's version.